A logistics team drives a desktop customs-form program with Claude. When one step in a multi-action turn fails, their code labels the leftover steps "skipped" in its own words. For the computer use toolset, `computer_toolset_20260801` on the Claude API, the wording is fixed. Every action after the failed one in a batch (several calls returned in one response) receives a `tool_result` in this form, with its own `tool_use_id`:

```json
{
  "type": "tool_result",
  "tool_use_id": "toolu_01Xf5W1sD8Q9aBcJ7kLmN2pQ",
  "toolset_name": "computer",
  "is_error": true,
  "content": "Not executed: an earlier computer action in this turn failed."
}
```

The `content` must match that sentence exactly, so it belongs in a constant. The failed action itself gets a description of the problem instead. If the team later adds the browser use tool, the constant cannot be shared, because that tool has a separate halt text.